Comments texted to a laundromat chain need to reach the right person: broken dryers go to the mechanic, and payment trouble goes to the office. The current script asks Claude what each message is about, then hunts through the reply for words like "machine" or "refund". A sentence such as "this is not about a refund" sends the message to the wrong desk.

Structured outputs on Claude Platform remove the keyword hunt. The developer sends a JSON schema along with the request, and Claude's response follows that schema. With a `category` field in the schema, every comment comes back as JSON whose `category` value the routing code reads directly. In the Python SDK, the shape is written as a Pydantic class and passed as `output_format` to `client.messages.parse()`. The feature is stable, and `claude-opus-5-6` is one of its supported models.